**Q: I've run a Seller Central catalog for years. My understanding is that the compliance skill in Claude's Amazon Selling Partner plugin runs before changes are written to a listing, as opposed to auditing afterward. True?**

That's right. The plugin's marketplace listing calls `listing-compliance` a "Pre-flight compliance gate before any listing write," meaning that the check comes ahead of the change. The skill identifies which Amazon listing and regulatory requirements apply. The requirements named are FDA, EPA, CPSC, FCC, FTC, disclosures, GTIN and category gating. The Amazon Selling Partner plugin connects an Amazon Seller Central account to Claude, has the seller review and approve every action according to its listing, and is currently in beta.